**Why a short task can run past its time target**

Halving the time allowed for a job that needs only one or two minutes leaves a lead-and-helpers agent team almost no space to work. Faced with that, Claude (`claude-fable-5-1` is the default in the Claude Cookbook's latency multi-agent notebook) may keep going beyond the target instead of dropping the task. This is the main caveat on the latency budget, the technique of adding a target number of seconds to the clock line each agent sees, and it is why budgets fit longer work better. Behavior may differ on Claude Opus 5 and earlier, where testing is incomplete.